An engineering manager is planning next year's roadmap. One internal Model Context Protocol (MCP) server asks the connected client to run model generations on its behalf, and someone on the team said that this ability is going away. The manager needs to know whether it will vanish next week or whether there is time to schedule the rewrite.

The ability is called Sampling, and it was deprecated in MCP protocol version `2026-07-28` through SEP-2577. Deprecated does not mean removed. Under the MCP feature lifecycle policy, Sampling remains in the specification for at least twelve months after that revision's release, and only then does it become eligible for removal. The manager can treat those twelve months as a minimum window, and can use it for the migration that existing implementations SHOULD make, which is integrating directly with LLM provider APIs.